**Allowed and disallowed handling of performance figures in /alts-brief**

Anthropic's Claude for Financial Advisors plugin includes the /alts-brief skill, which treats performance metrics for alternative investments as pass-through data from the alts platform (iCapital, Addepar or CAIS). The metrics are IRR (internal rate of return), TVPI (total value to paid-in), DPI (distributions to paid-in) and RVPI (residual value to paid-in).

| Topic | The skill tells Claude to | The skill tells Claude not to |
|---|---|---|
| IRR, TVPI, DPI, RVPI | Report them as the platform computed them, cite it, and narrate or rank them (best and worst, early vs. mature) | Recompute one, or derive one that the platform didn't return |
| A metric the platform answered without | Mark it "not available" (pending if an error kept it from the read) | Guess, show a dash implying zero, or substitute another metric |
| MOIC (multiple on invested capital) and TWR (time-weighted return) | Say when they are absent, as they commonly are although commonly requested | Offer TVPI in their place |
| Return period | Treat returns as inception-to-date | Compute a per-quarter IRR from period figures |
| Net or gross | Say which basis applies | Mix the two in one comparison |
| Commitment, called, unfunded | Show three separate figures | Derive "% funded" or reconcile them |

The last row has a stated reason: the three amounts are reported independently, are not meant to tie, and dividing them can give more than 100%. A paid-in percentage appears only when a platform reports one, with a citation. Where a position has two different value figures, the brief shows one and says which.

Before displaying IRR, Claude is to check whether it arrived as a decimal fraction. An implausibly large result is flagged as reflecting an early or unusual cost basis.